# How to prepare the practice profile for escalation-flagger

The escalation-flagger skill, part of the commercial-legal plugin in anthropics/claude-for-legal, names the approver for a contract issue by reading your team's practice profile. These checks confirm that the profile holds what the skill looks for.

**1. Open the profile.** The file is `~/.claude/plugins/config/claude-for-legal/commercial-legal/CLAUDE.md`, and the skill reads its `## Escalation` section. The plugin's cold-start interview, held on first use, should have captured that section. If it is missing or vague, the skill tells Claude to say so, and the profile needs editing.

**2. Check the matrix columns.** The skill expects four: who can approve, the threshold, whom the issue escalates to, and the channel. Its sample looks like this:

| Can approve | Threshold | Escalates to | Via |
|---|---|---|---|
| Paralegal | Standard terms, <$50K | Counsel | Slack |
| Counsel | Non-standard but within fallbacks, <$500K | GC | Slack or email |
| GC | Everything else | CFO/Board | Meeting |

These rows illustrate the structure. The thresholds that apply are the ones in your team's own profile.

**3. List the automatic escalation triggers.** These items go up regardless of dollar value. Typical entries, according to the skill, are unlimited liability, IP assignment and anything on the playbook's "never accept" lists.

**4. Look at `## Matter workspaces`.** When `Enabled` is `✗`, the default for in-house users, the skill works from practice-level context and ignores the matter machinery. When workspaces are enabled but no matter is active, Claude is told to ask which matter applies and to offer `/commercial-legal:matter-workspace switch <slug>` or the answer `practice-level`.